**Claude apps gateway login works locally but fails behind an ALB**

Moving Claude apps gateway behind an Application Load Balancer (ALB) can break a login that succeeded locally. The identity provider (IdP) is being handed an incorrect `redirect_uri`, because the gateway's `public_url` still points at the local or inner `http://` origin. Two changes repair it. Register `<public_url>/oauth/callback` with the IdP using the external address, and put that external `https://` origin in `listen.public_url`.